**Q: How do I build a tool loop for Claude in Go, and how can I tell when it's finished?**

Use the tool runner, a beta helper in Anthropic's Go SDK that runs tools when Claude calls them. `client.Beta.Messages.NewToolRunner` takes a slice of tools and a `BetaToolRunnerParams` value, which holds the message parameters and a `MaxIterations` bound. Advance it with `NextMessage(ctx)`. A `nil` message signals that the conversation is complete. In this example, `getWeather` is a tool you defined earlier:

```go
runner := client.Beta.Messages.NewToolRunner(
	[]anthropic.BetaTool{getWeather},
	anthropic.BetaToolRunnerParams{
		BetaMessageNewParams: anthropic.BetaMessageNewParams{
			Model:     anthropic.ModelClaudeOpus5_6,
			MaxTokens: 1024,
			Messages: []anthropic.BetaMessageParam{
				anthropic.NewBetaUserMessage(anthropic.NewBetaTextBlock(
					"What's the weather in San Francisco?",
				)),
			},
		},
		MaxIterations: 10,
	},
)

for {
	message, err := runner.NextMessage(ctx)
	if err != nil {
		log.Fatal(err)
	}
	if message == nil {
		break
	}
}
```

The loop checks `err` first, then breaks once no message comes back.